**Q: Before we ship anything on Resumable Messages, our contracts person is asking whether it's generally available and which terms cover it. What do I tell her?**

Tell her that it is not generally available. Resumable Messages, the Claude Platform feature for resuming a turn across requests, is in beta, and it uses the beta header `resumption-2026-10-08`.

Two sets of terms apply. The first is your company's agreement with Anthropic, for example the Commercial Terms of Service (https://www.anthropic.com/legal/commercial-terms). The second is the Beta Services section of the Service Specific Terms (https://www.anthropic.com/legal/service-specific-terms). She should read that Beta Services section alongside whichever agreement your company holds.